**`resized_size`: computing Claude's processed image size in Python**

`resized_size` returns the size the Claude API resizes an image to, before padding. It keeps a size that already fits, swaps dimensions and recurses for portrait images, and otherwise binary-searches for the largest width that fits. Pass 2576 and 4784 for Claude 4.7 and later models, or 1568 and 1568 for all others.

```python
import math

def resized_size(width, height, max_edge, max_tokens):
    def fits(w, h):
        return (math.ceil(w / 28) * 28 <= max_edge and math.ceil(h / 28) * 28 <= max_edge
                and math.ceil(w / 28) * math.ceil(h / 28) <= max_tokens)
    if fits(width, height):
        return width, height
    if height > width:
        h, w = resized_size(height, width, max_edge, max_tokens)
        return w, h
    aspect = width / height
    lo, hi = 1, width  # lo always fits; hi never fits
    while lo + 1 < hi:
        mid = (lo + hi) // 2
        if fits(mid, max(round(mid / aspect), 1)):
            lo = mid
        else:
            hi = mid
    return lo, max(round(lo / aspect), 1)
```